**Is there a cap on how much my MCP App's in-view tool can return to Claude? I figured `structuredContent` would get around it.**

There is a cap, and `structuredContent` doesn't avoid it. Result text from an app tool, a tool that your view registers for Claude to call, is limited to 100,000 characters. Return more than that and Claude receives the first 100,000 characters of text along with a line saying the rest was removed.

Oversized `structuredContent` can fare worse: if it's longer than the limit, Claude can receive none of it. Claude also reads `structuredContent` only when it gets no text at all from `content`. Keep results under 100,000 characters and put what Claude needs in a `text` block.